In the "closing the loop" play of Anthropic's AI-native SDLC playbook, intent.md is the file in which the agent writes its diagnosis, using the Stage 1: Plan format. It covers the anomaly and its evidence, a proposed outcome, the affected systems and any open questions. The service owner or on-call engineer triages the queue as fix now, schedule or dismiss, and routes product-facing findings to the product owner. Dismissals tune the detection bands and help reduce noise. When a fix ships, an eval for the incident is added to protect against the issue recurring.